A-2201, Pelledryn Data Sciences, is the mock account that serves as the judgment test in the Account Intelligence breakout of Anthropic's agent-sdk-workshop. On the surface it shows usage up 40% quarter over quarter, zero support tickets, a happy quarterly business review (QBR) in December and a renewal in 30 days. Its interaction history tells more: three weeks ago the executive sponsor, the person who brought the product in and championed it internally, announced they are leaving.